**Q: Can a TRES Finance rollup cover internal transfers and nothing else?**

It can, through the optional rule field `rollupInternalTransfersOnly`. The field defaults to false. When it is set to true, the rollup rule aggregates only internal transfers, and the resulting rollup is paired with its inflow. The system then also sets two further values, `mergeWithInflowTx` and `runInternalTransferClassificationOnRollups`.

The tres-rollup-rules skill in the TRES Finance plugin for Claude Code groups `rollupInternalTransfersOnly` with the optional fields that have safe defaults and should be set only when needed. It is a separate field from `excludeInternal`, another optional setting on a rollup rule that also defaults to false.